Hannah maintains the pricing spreadsheets at a company that resells Zoom. Copying prices by hand takes her too long, so she asks a developer to fetch the price list as a file and look up individual offers automatically. The developer wants to know how many permissions to plan for.

One scope covers it. In the granular OAuth scopes reference that ships with the Zoom plugin for Claude, in anthropics/knowledge-work-plugins, a granular scope is the permission string listed beside each Zoom API endpoint. All three Zoom Commerce Product Catalog endpoints share the same one:

```
zoom_commerce:read:product_catalog:admin
```

That scope is listed for getting the details of a Zoom product or offer, for getting the pricebook in a downloadable file, and for getting the Zoom Product Catalog for a Zoom Partner. Hannah's pricebook download and her offer lookups both fall under it.